Programmatic tool calling on the Claude API presents a developer's tools to Claude as callable Python functions. The approach works because Claude is trained on large amounts of code, and the function form lets it use that strength. Tool composition shows the benefit: chained calls, loops, and conditionals are written as ordinary Python control flow, in place of a series of round trips through the model.